# What Claude Code Checkpoints Are For

A checkpoint in Claude Code is a restore point for the files Claude edits. You reach checkpoints through the rewind menu, which opens when you run `/rewind` or its alias `/undo`. Four kinds of work benefit most.

**Exploring alternatives.** You can let Claude try one implementation, rewind, and try another without giving up the point you started from.

**Recovering from mistakes.** When an edit introduces a bug or breaks something that worked, rewinding undoes it quickly.

**Iterating on features.** Variations are cheap to test, because you can return to a state that worked.

**Freeing context space.** The rewind menu can also compress conversation. After a long, verbose debugging session, select a prompt near the midpoint and choose **Summarize from here**. Everything from that point forward becomes a summary, while your initial instructions stay intact.

## Where the mechanism stops

Checkpoints follow the files that Claude's file editing tools touch. If only Bash commands ever changed a file, Claude Code does not track it, and `/rewind` leaves it exactly as it is. Reverting that file requires version control, such as Git.

That boundary reflects the purpose of the feature. Checkpoints provide quick recovery at the level of a session, and they do not replace version control. Commits, branches, permanent long-term history and collaboration with other people still belong in Git or a similar system. In practice, you rewind to back out of the last few prompts, and you commit to keep a result.